# Troubleshooting: Standing Context Takes Up Room in Unrelated Claude Chats

**Symptom.** Material you gave Claude for one topic is present in chats where it has no use, and it occupies part of the context window, the body of material Claude reads along with your message.

**Check what is always present.** The system prompt from Anthropic, your own global instructions, and memory notes (if memory is turned on) take up room in every chat. Anything you placed in your global instructions is therefore carried into all conversations.

**Check where your files are kept.** Files in a folder, which you and Claude both write, normally need little room until they are used, because Claude reads a file when the task calls for it. A Claude project is the exception. There Claude can read all of the files in every chat, so project files do not have the low cost of other folder files.

**Fix for occasional background.** Context that matters to some conversations and not others belongs in folders. Claude can keep it organized there and pull it in only when it is relevant. If room in the context window is the concern, use a folder that is not a Claude project.

**Fix for job-specific instructions.** If the text describes how to do one kind of job, make it a skill, which is a set of standing instructions you trigger when helpful. Claude loads a skill's instructions once it is triggered, and until then the skill takes up little room.